The sharing menu of a Claude project lists all current members along with their permission levels. It is also where permissions change: open the menu and select a new role for the member. To take access away, the project creator clicks the member's current role and selects "Remove access." Project sharing applies to classic projects on Team and Enterprise plans, unless an admin has turned it off.